**Newbie question: what am I actually giving up or gaining when I move the effort setting on Claude Sonnet 5?**

Effort is a parameter that sets the balance between Claude's intelligence and the tokens it spends. Turning it down on Claude Sonnet 5 gives up some capability, and you get faster speed and lower costs in return.

If you leave it alone, you get `high`, the default, which balances token usage and intelligence for most use cases. That's a sensible place to begin. For the hardest coding and agentic tasks, raise it to `xhigh`, the recommended setting for that kind of work. The remaining levels, `low`, `medium` and `max`, are there to experiment with when you want to tune token usage and intelligence further. At `high` or above, leave headroom in `max_tokens` for thinking and tool calls.